**Beyond the usual HTTP failures, are there endpoint-specific error codes to handle when adding a service account to a workspace?**

One is listed for the Claude API's Add Workspace To Service Account endpoint, `POST /v1/organizations/service_accounts/{service_account_id}/workspaces`: `sandbox_egress_restricted`, which comes with HTTP status 403. You'll find the code in the response body as the value of `error.details.error_code`, so read that field when you get a 403 and want to know whether this is the error you hit. The endpoint can also return the general HTTP errors, as any method can, which means your handler should cover those too. Separately, an archived workspace produces a 400.